An annual Claude Team plan charges the organization for the whole year up front. Seat upgrades made during that year are prorated for the days left in the subscription year, following the same approach that monthly Team plans apply to the days left in a billing cycle. The prorated amount for an upgrade is charged immediately.